Amazon Bedrock, Gemini Enterprise Agent Platform and Microsoft Foundry are the three options Anthropic lists for customers who want to reach Claude through their own cloud provider. Using a Claude account is the alternative. Anthropic puts this choice under the heading "Runs where your data lives," and it applies to Claude Cowork, the product that completes tasks across a user's files and tools.